Two `tools/call` requests sent to the same Model Context Protocol (MCP) server can come back in different forms: one as a lone JSON object with `200 OK` and `application/json`, the other as a Server-Sent Events stream belonging only to that call. The server makes this choice separately for every request, so a client has to handle either reply. Each call also travels as a separate POST to a single URL called the MCP endpoint. This is the request and response pattern of the Streamable HTTP transport in protocol revision 2026-07-28.